Lucia, an iOS contractor joining a project for a few weeks, has just added the Kobiton Testing plugin from the Claude marketplace and wonders how her Kobiton login details get onto her computer and where they end up. The plugin provides a command for it:

```
/setup
```

Running `/setup` fetches Kobiton credentials from the authenticated MCP server and writes them to the file `~/.kobiton/.credentials`, inside a `.kobiton` folder in her home directory. The credentials come from the MCP server, which is the authenticated one, and that path is where Lucia will find them afterwards. To confirm the result, she can use the plugin's other command, `/doctor`, whose read-only health checks cover the CLI, credentials and profile.